**Did the agent open its preferences file?**

A developer wants to confirm that an agent consulted its stored preferences during a Claude Managed Agents session. The agent handles a mounted memory store (beta) with the same file tools it uses elsewhere in the sandbox, so the evidence looks like any other tool call. In the session's event stream, look for the tool that touched the store's mount path: its activity is reported through `agent.tool_use` and `agent.tool_result` events.